**Q: Any concrete example of a large code migration done with Claude Fable, and how long it took?**

Anthropic's case study on the trading firm Jane Street gives one. A Jane Street researcher had built a large Python application, and he first used Claude Fable to refactor it, organizing the sprawling code into a clean structure. He then migrated the codebase to a more robust language in about a week. According to the case study, similar work would normally have taken a team months to complete. The result is also one of the case study's two headline figures: about one week to migrate a large codebase with Claude Fable, down from months.